**Keeping the click-through when saving a copy**

Before a planning workshop, a chief of staff pastes screenshots of her team's Claude usage charts into slides. Each time someone asks what sits behind a number, the flat picture has no answer. She also wants to look at a narrower slice of the work than the top-level groups.

Smart reports, available on Claude Enterprise once turned on in the organization's settings, handle both needs. A report can be filtered by subcategory, which narrows the view. It can also be downloaded as HTML with its drilldowns intact. Drilldowns are the click-through views, such as opening a workstream to see its sessions ranked by cost. With the HTML file in place of screenshots, she can click into the details during the workshop and answer follow-up questions from the report itself.